**Re-running a script that sets marketplace defaults**

Running the same configuration twice against a Claude Enterprise organization's plugin marketplaces is harmless the second time, because writing the value already in place has no effect. The first run deserves more thought. It is one-way, as neither the Plugins API nor claude.ai can put a marketplace's default back to `null`. It also registers as a change on a marketplace that never had a default, even if the script writes the `not_available` that the marketplace was already displaying. The field involved is `default_installation_preference`.